**React gotchas listed by the zoom-meeting-sdk-web skill**

The zoom-meeting-sdk-web skill in the partner-built Zoom plugin lists React gotchas drawn from Zoom's official Meeting SDK samples. "Client Recreation" happens when `createClient()` sits in the component body and runs on every render, and the fix is to persist the client with `useRef`. "Direct DOM" refers to the sample's use of `getElementById`, which should become `useRef<HTMLDivElement>` in production. "No Error State" means silent failures, solved by adding `useState` for error handling.

```tsx
const clientRef = useRef<ZoomClient | null>(null);
const containerRef = useRef<HTMLDivElement>(null);
const [error, setError] = useState<string | null>(null);
```